Three different remedies exist for a refused environment setting in the Claude Tag API, which is in beta for Claude Enterprise organizations only. Asking an organization owner to make the change in claude.ai resolves a `400` with `runner_pool_restricted`. Choosing an active environment resolves a `400` with `environment_archived`. Fixing the setting's value, while leaving the path ID alone, resolves a `404` with `environment_not_found`, which appears when the organization can use no such environment or runner pool there. All three messages begin with the field name `settings.environment_id`.